**Where does Claude Code store the output style I pick?**

*I changed how Claude Code responds, and I'm curious which file that went into. Does it depend on how I chose it?*

There are three ways to pick an output style, the instruction set that controls Claude's role, tone, and response format: the `/output-style` command, a menu, or a settings file that you edit yourself. The menus are the terminal's `/config` menu and the one in the VS Code extension, which needs Claude Code v2.1.257 or later. Whether you use the command or either menu, Claude Code writes the choice to `.claude/settings.local.json`, which is the local project level. If you edit by hand, the field is `outputStyle`.